"Why is my token counter throwing errors about signatures?" asks the developer of a language-tutoring app. Before every reply, the app measures the conversation with `/v1/messages/count_tokens`, and lately that call fails with a 400 saying a `thinking` block "is bound to a different conversation." The real `/v1/messages` request never gets sent.

The cause is preserved thinking. On models such as Claude Haiku 5.5, a thinking block's `signature` records the system prompt, tool set and earlier messages, and replaying the block after any of them changed fails the check. The token-counting endpoint runs that check too. When `thinking.block_binding.prefix_mismatch_behavior` is `"error"`, an app that counts tokens before each request meets the 400 at the count endpoint first.

The developer should therefore look for whatever rewrote the earlier conversation, such as a re-rendered system prompt, and treat the error as a history problem.